Suppose a session exists to produce one thing: a single report, dataset, pull request or other artifact. In Claude Managed Agents, which is in beta, that kind of job is the case for an outcome, a definition of done that a grader checks on each iteration. Client code should therefore open the session by sending `user.define_outcome`, and a plain `user.message` is the wrong default here.